Migrations, audits, and bug hunts across a whole codebase are large engineering tasks that Claude can carry from beginning to end within one Claude Code session. Expect such a run to consume more tokens than a typical session and possibly to continue for hours. On Claude Enterprise plans, custom roles grant or restrict this through the capability named Claude Code dynamic workflows.